Suspecting a nightly maintenance window, a developer at a coffee chain charts when Claude's bulk loyalty-point updates fail. The failures show up in the morning, at lunch and after midnight, with no quiet period to schedule around.

This pattern is expected on a Claude Enterprise MCP tunnel. The tunnel client, which connects to the tunnel and receives its requests, has its connections close routinely and at any time of day. A call in progress at that moment can fail. The member or Claude then has to send the failed call again.

The bulk update runs long, and a long call faces more risk of interruption. The work belongs in the MCP server: the tool must be safe to call more than once, so that a repeated request leaves each customer's balance as a single run would.